Coordination costs typically outweigh the benefits of using several LLM agents, Anthropic says, unless one of three constraints holds: context from one subtask pollutes another and hurts performance, independent subtasks can run in parallel, or specialized tools and prompts would conflict inside one agent. Under those conditions Anthropic has seen multiple agents consistently beat a single one, both in systems it built and with teams running them in production. The three cases are set out in its January 23, 2026 article "Building multi-agent systems: When and how to use them."